A correct plan for ending Anthropic's access to a Google Cloud customer-owned bucket shows no additions, no changes, and deletions of just one resource type, `google_storage_bucket_iam_member`. Five targets produce it, along with five variables copied from the most recent apply. In the Enterprise Frontier Safeguards (EFS) beta, once the Anthropic account team has confirmed that the bucket is no longer in use, the command is `terraform destroy`:

```bash
terraform destroy \
  -target=google_storage_bucket_iam_member.object \
  -target=google_storage_bucket_iam_member.list \
  -target=google_storage_bucket_iam_member.bucket \
  -target=google_storage_bucket_iam_member.review_object \
  -target=google_storage_bucket_iam_member.review_bucket \
  -var "project_id=acme-claude-storage" \
  -var "project_number=123456789012" \
  -var "organization_id=8a3f2c1e-5b7d-4e9a-a1c6-2f4e8d0b7c35" \
  -var "bucket_name=acme-claude-retention" \
  -var "region=us-east5"
```